A failed check titled **This change breaks a policy file** means that the `.claude/approvals.yml` in a GitHub pull request is invalid and should be corrected there, before merging. The signal to merge is a comment from Claude saying it "found the policy file in this change valid". These outcomes come up while turning on Claude Approvals in observe mode, a step that uses a standalone pull request opened from a branch in the repository.